Hoping to keep model work in the United States, the author of a Python screenplay feedback script typed "please process this in the US" into the user message. The sentence sits in the prompt, but location is chosen by a request parameter.

On the Claude API, that parameter is `inference_geo`, which controls where model inference runs. With the Python SDK it goes directly into `client.messages.create` as a top-level argument, next to `model` and `max_tokens`:

```python
client = anthropic.Anthropic()

response = client.messages.create(
    model="claude-opus-5-6",
    max_tokens=1024,
    inference_geo="us",
    messages=[
        {"role": "user", "content": "Give notes on this opening scene."}
    ],
)
```

The value `"us"` restricts inference to US-based infrastructure. `claude-opus-5-6` qualifies because the parameter is supported on Claude 4.6 and later models; earlier models answer with a 400 error. US-only inference is priced at 1.1x the standard rate.